**Where `BetaSpendSummary` pages come from in Go**

Effective spend limits for an organization are served at GET /v1/organizations/spend_limits/effective. The Anthropic Go SDK delivers them as `anthropic.BetaSpendSummary` items inside a `*pagination.PageCursor`. Code written to expect `anthropic.BetaSpendLimit` items, which `SpendLimits.List` provides, does not match this result. The beta call lives on the nested `Effective` service, takes `anthropic.BetaOrganizationSpendLimitEffectiveListParams`, and is written `client.Beta.Organization.SpendLimits.Effective.List`.

```go
summaries, err := client.Beta.Organization.SpendLimits.Effective.List(
	ctx,
	anthropic.BetaOrganizationSpendLimitEffectiveListParams{},
)
if err != nil {
	return err
}
```